**Self-test: five operator problems for MCP tunnels on Docker Compose**

These problems cover MCP tunnels on Claude Platform (research preview). Commands run inside the `mcp-tunnel/` deployment directory.

**1. Who is responsible for the server certificate's expiry date?**
You are. Monitoring expiry and renewing in time falls to the operator. With programmatic access, where a `setup` service authenticates through Workload Identity Federation, renew with `docker compose run --rm setup renew-cert --output=dir:/data`.

**2. What process does that command start?**
It runs `/setup renew-cert --output=dir:/data`. The CLI arguments replace the service's `command`, which holds the `init` arguments, and the `entrypoint` is retained.

**3. Your tunnel has no programmatic access. How do you get a new 90-day certificate?**
Export `TUNNEL_DOMAIN` if the shell is fresh, create a signing request from the current key, and sign it:

```bash
openssl req -new -key data/tls.key -out /tmp/server.csr \
  -subj "/CN=${TUNNEL_DOMAIN}"
openssl x509 -req -in /tmp/server.csr \
  -CA data/ca.crt -CAkey data/ca.key -CAcreateserial \
  -out data/tls.crt -days 90 \
  -extfile data/tls.ext
```

**4. You installed without setting `TUNNEL_ID`, and your federation rule is workspace-scoped. Which conditional variables do you export before re-running setup to rotate the token?**
Export `ANTHROPIC_WORKSPACE_ID` (`wrkspc_...`), because the rule is workspace-scoped. Leave `TUNNEL_ID` (`tnl_...`) unset, as it is set only when it was set during install.

**5. Does a third VM need its own token and certificates?**
No. All replicas work with the same tunnel token and certificates. Copy `mcp-tunnel/` to the VM, set `TUNNEL_TOKEN`, and run `docker compose up -d`.